Keeping a Go SDK in step with a parallel Python SDK can be automated so that each merged Python PR produces a ported change and a matching pull request. A newly opened PR can also be checked against a team's own security and performance checklist, with inline comments in place ahead of human review. Anthropic calls these library port and bespoke code review, the two early-user patterns it listed on April 14, 2026 for GitHub routines in Claude Code.